**Which files Claude can reach when a Claude Code session begins**

Launch Claude Code from a project folder, and the files Claude has access to by default are the ones in that folder. The launch location isn't fixed for the whole session, though: working in a worktree or running `/cd` are two ways the session can relocate. Until such a move happens, the folder you started from is what Claude Code calls the session's primary working directory.